**Apart from apps, what else can Claude build or change in Millentic?**

Through the Millentic connector, Claude can create and edit the rest of a Millentic setup, beyond the internal apps that Millentic calls Interfaces. That covers saved queries and models, which keep business logic in one place. It also covers dashboards, scheduled automations and forms. Reports belong on the list too, and their role in Millentic is to deliver recurring analysis. Editing is included alongside creation, so the connector applies to resources that already exist in your setup as well as to new ones.